# Four Kinds of Breaking Change in the Zoom Meeting SDK for Linux, Compared

A breaking change is a difference between SDK versions that stops existing code from building or working as before. The Meeting SDK Linux scenarios guide in the partner-built Zoom plugin (repository anthropics/knowledge-work-plugins) names four common kinds and pairs each with an example and a mitigation.

| Kind of change | The guide's example | Mitigation |
|---|---|---|
| A struct field is renamed | `withoutloginuserJoin` becomes `withoutLoginUserJoin` | Use `#ifdef`, or update the code |
| A method signature changes | `subscribe(user_id)` becomes `subscribe(user_id, type)` | Check return codes |
| An enum value is renamed | `SDKERR_NORECORDINGINPROCESS` becomes `SDKERR_NO_RECORDING_IN_PROCESS` | Map old names to new names |
| A new field is required | `app_privilege_token` becomes mandatory | Add it to config |

The two renames alter only the spelling of an identifier. In the struct example the difference is capitalization, with "Login" and "User" gaining capital letters. In the enum example the difference is the underscores between words. Their remedies differ: the struct field gets a preprocessor conditional or a direct edit, while the enum value gets a mapping from old to new.

The other two changes alter what the bot has to supply. The `subscribe` example gains a second argument, `type`, and the guide's answer is to check the return codes. The mandatory `app_privilege_token` is handled in configuration.

Checking return codes matches two items in the guide's resilient bot checklist. A bot should parse SDK error codes so that it can adapt its behavior, and it should log everything so that version-specific issues can be debugged.